"Browser or WebView Readiness", step 2 of the Zoom plugin's Virtual Agent 5-Minute Runbook in anthropics/knowledge-work-plugins, lists what the page environment has to permit. The CSP (Content Security Policy) must allow the Zoom SDK script, websocket, media and wasm execution. No blocker or proxy may be stripping `zcc-sdk.js`. One check applies only to WebViews: when Zoom Virtual Agent runs in a WebView, JavaScript must be enabled.